**Why last month's transcripts are still there**

A developer running a trivia-question generator tests large batch jobs in which one agent hands work to many others. Weeks later she notices that the old transcripts are still available, though she had assumed they would disappear once each job finished.

Her jobs are workflow runs in Claude Managed Agents (beta): executions of programs that an agent writes to run many agents. Managed Agents sessions are stateful resources, and their transcripts persist until you delete them. If she wants the test transcripts gone, she has to delete them herself.

Workflow runs are also not eligible for zero data retention (ZDR). There is one exception, which is self-hosted Managed Agents under Legacy ZDR. Outside that case, a design built on workflow runs shouldn't assume ZDR applies.